**The cache read and write prices listed for Claude models: do they cover any cache duration?**

They don't. The prompt caching prices that Anthropic lists for each model on the Claude Platform reflect a 5-minute TTL, or time to live. Claude Opus 5.5's $0.20 read and $5 write per million tokens, for example, are 5-minute figures, and the same condition applies to the cache rates shown for Fable 5.1, Sonnet 5.5 and Haiku 5.5.

Extended prompt caching is also available, and Anthropic documents it separately. Read and write prices vary by model, so check the rates for the one you use.